**Doesn't the Artifacts toggle also control connector calls?**

*I'm an Owner on our Team plan. I figured the main Artifacts switch was where I'd decide whether pages published from Claude Code can pull fresh data through MCP connectors, but I can't find that option next to it.*

It's in a different place. Artifacts are the live pages Claude Code publishes to claude.ai, and the connector calls they make have their own control. Go to **Organization settings > Capabilities** in claude.ai and use the **Enable artifact connectors** toggle. It is separate from the **Artifacts** toggle under **Organization settings > Artifacts**, which turns artifacts themselves on or off. Owners on Team and Enterprise plans manage both settings.